Mention to Claude that a deadline moved, and the next conversation already knows. That works because Claude records individual topics during the chat itself instead of summarizing a conversation once it is over. Claude decides to save things without being asked, though saying "remember this" stores a detail directly, and Settings is where the user can read and change the saved content whenever they like. This topic-by-topic saving is how Claude's memory feature stores information.